**A send-message tool as the companion to progress updates**

A tool that sends the user a message is the way to show exact text during a Claude turn. The developer gives Claude this tool, and Claude uses it for content such as code that has to appear precisely as written. Progress updates (Claude API beta; `thinking` blocks on supported models such as Claude Mythos 5.1) cannot fill that role, because the text they return is a summary of the note Claude wrote between tool calls.